**Replacing the toy task with real work**

Ingrid runs the back end of an online bookshop. She has watched demo agents sleep and send messages, and now wants them to check stock levels.

The Claude Cookbook recipe "Async multi-agent orchestration" (June 2026, Anthropic Python SDK with `asyncio`) is adapted in two steps. She adds her tool definition to the `tools` argument of the recipe's `run_agent` function, and she adds a handler for it to `extra_dispatch`, the dictionary that maps tool names to async functions. The tool below is Ingrid's own, and `BASE_TOOLS` is the recipe's pair of messaging tools:

```python
CHECK_STOCK = {
    "name": "check_stock",
    "description": "Return the stock level for a book.",
    "input_schema": {
        "type": "object",
        "properties": {"isbn": {"type": "string"}},
        "required": ["isbn"],
    },
}

async def dispatch_check_stock(block) -> str:
    isbn = block.input["isbn"]
    return await my_stock_lookup(isbn)  # her own function

# arguments to run_agent:
tools=[CHECK_STOCK, *BASE_TOOLS],
extra_dispatch={"check_stock": dispatch_check_stock},
```

Every further domain tool needs the same pair of definition and handler.